A prompt, a screenshot, or a Figma file can each serve as the starting point for a working Next.js web app, according to Vercel's listing on the Claude Marketplace. The Vercel tool that performs this conversion is v0. Further development is not limited to that tool, since the app can be carried forward in Claude or in v0 itself.